**Q: I thought a Claude project was basically a folder of chats and files. Has Anthropic explained anywhere why it now works like a conversation?**

Yes. The launch announcement, "Projects redesigned: from folder to conversation" (https://claude.com/blog/projects-redesigned), explains the thinking behind making a project a conversation with Claude.

What you remember are classic projects, the earlier kind in claude.ai chat and Cowork. They group conversations and reference files but have no threads. A redesigned project is one ongoing conversation in which Claude coordinates a stream of related work and starts a thread for each task. These Projects are in public beta on Pro, Max, Ultra, Team, and Enterprise plans.